The roots listed in `allowedWorkspaceFolders`, a managed configuration setting of Claude Desktop on third-party (3P), set a boundary in both the Claude tab and Code sessions. In the Claude tab, folders outside the allowed roots can't be attached. In Code sessions, Claude's file tools can't open files outside the allowed roots, with two exceptions: plugin files and, in a local session, Claude Code's own plan files. Shell commands in Code sessions follow separate rules set by the sandbox.